`CLAUDE_CODE_DROP_UNAVAILABLE_DEFERRED_TOOL` controls what Claude Code does with a deferred tool call when you resume a session with `-p` and the tool for that call isn't available. Set to `1`, it drops the call. Left unset, the call remains pending, and a prompt you send never reaches Claude. The variable requires Claude Code v2.1.319 or later.

```bash
export CLAUDE_CODE_DROP_UNAVAILABLE_DEFERRED_TOOL=1
```